An RGB copy of a Zoom Video SDK raw frame needs width × height × 3 bytes, and allocating that memory anew for each frame is what one performance tip in the partner-built Zoom plugin of anthropics/knowledge-work-plugins avoids. The buffer and its current size are stored as members of the capture delegate, and a fresh allocation happens only if the required size differs from the stored one. That delegate is a class implementing `IZoomVideoSDKRawDataPipeDelegate`.

```cpp
if (size != m_bufferSize) {
    delete[] m_rgbBuffer;
    m_rgbBuffer = new unsigned char[size];
    m_bufferSize = size;
}
```